A backend developer named Tomasz has to change a billing function, and he doesn't know what else in the project depends on it. He needs to see where it is defined, what calls it, and which tests sit near it.

The Graphify plugin for Claude covers these questions for repositories indexed in a Graphify workspace. Once connected, Claude can find symbol definitions, meaning the places where named pieces of code such as functions are declared. It can inspect callers (code that invokes a function) and callees (code that the function invokes), trace paths through the code, and locate related files and tests. To investigate the likely impact of a change, it uses source locations and graph evidence. Tomasz should read impact and test results as incomplete by nature, since Graphify's listing says they don't guarantee complete coverage.